Agent Skills load in three levels, a design called progressive disclosure, and Anthropic gives an approximate token cost for each. Metadata, meaning the skill's name and description, loads at startup at about 100 tokens per skill. Instructions, the body of the SKILL.md file, load when the skill is triggered and take under 5k tokens. Resources and code, such as reference files, scripts, and templates, load as needed and cost nothing until accessed. Scripts return only their output.